**Hi, beginner question. Someone told me to "use Sonnet 5.5". How does a name like that turn into the string the Claude API wants?**

The alias for Claude Sonnet 5.5 is `claude-sonnet-5-5`. Current aliases are lowercase and take the shape `claude-<family>-<version>`, with a hyphen where the friendly name has a dot. Claude Fable 5.1 becomes `claude-fable-5-1`, and Claude Haiku 4.5 becomes `claude-haiku-4-5`.

Four models have a whole-number version, and their aliases end in a bare `-5`: `claude-fable-5`, `claude-mythos-5` (verified organizations only), `claude-opus-5` and `claude-sonnet-5`.

Use the pattern to read aliases, not to invent them, because incorrect IDs cause API errors. The Models API lets you look one up:

```bash
curl https://api.anthropic.com/v1/models/claude-sonnet-5-5 \
  -H "x-api-key: $ANTHROPIC_API_KEY" \
  -H "anthropic-version: 2026-10-21"
```